Choosing where to host a Claude agent starts with listing what the agent depends on. If the list includes a managed agent service, skills, a connector for MCP, or tools called programmatically, Amazon Bedrock's `bedrock-runtime` endpoint (the `InvokeModel` and `Converse` APIs) cannot supply them. By name, the unsupported features are Claude Managed Agents, Agent Skills, the MCP connector and programmatic tool calling.